**Q: I've evaluated all three RAG pipelines from the Claude Cookbook. How do I see them side by side in a single chart?**

The July 2024 Claude Cookbook guide "Retrieval augmented generation" does this with `plot_performance`, a Python helper that belongs to the notebook itself. Call it after the evaluations have run:

```python
plot_performance(
    "evaluation/json_results",
    ["Basic RAG", "Summary Indexing", "Summary Indexing + Re-Ranking"],
    colors=["skyblue", "lightgreen", "salmon"],
)
```

The first argument is the results path, `"evaluation/json_results"`. The list names the three pipelines that the guide builds as Levels 1, 2 and 3: basic RAG, summary indexing, and summary indexing with re-ranking by Claude. The `colors` argument supplies three colors for the chart: `skyblue`, `lightgreen` and `salmon`.